A voice assistant for commercial kitchens goes silent for a moment in the middle of some streamed replies. The developer wants to play a short chime at the instant Claude starts hunting through its tool catalog.

The Claude API signals that moment when the tool search tool, which loads tool definitions on demand, runs with streaming enabled. A `content_block_start` event opens a `server_tool_use` block named after the search tool. The pattern follows in a `content_block_delta` event, as an `input_json_delta` carrying `partial_json`:

```sse
event: content_block_start
data: {"type": "content_block_start", "index": 1, "content_block": {"type": "server_tool_use", "id": "srvtoolu_xyz789", "name": "tool_search_tool_regex"}}

event: content_block_delta
data: {"type": "content_block_delta", "index": 1, "delta": {"type": "input_json_delta", "partial_json": "{\"pattern\":\"weather\"}"}}
```

The stream then pauses while the search runs, which explains the silence. The app triggers its chime when a `content_block_start` arrives with type `server_tool_use` and name `tool_search_tool_regex`.